To confirm that a freshly started Docker Compose tunnel stack works along its whole path, make a call that begins on Anthropic's side and targets an MCP server behind the tunnel, known as an upstream MCP server. MCP tunnels on Claude Platform are in research preview. When the sample server `hello-mcp` is mapped to the `echo` route, the address for this check combines that route name, your tunnel domain and the `/mcp` path:

```text
https://echo.<your-tunnel-domain>/mcp
```